Samir is prototyping a support bot and uses Claude Code to help him work with Managed Agents. After a day of experiments he noticed that all the test sessions were still there, and he had assumed Claude would tidy them up on its own.

Claude Code's `claude-api` skill handles this kind of work, and version 2.1.300 (October 14, 2026) changed its approach to cleanup. The skill leaves Managed Agents sessions in place unless you ask to archive or delete them. That suits Samir when he wants to come back and inspect an earlier run.

When he does want them gone, he has to say so explicitly, for example: "Archive the Managed Agents sessions from today's tests," or "Delete the session we just created." Without such a request, the sessions remain.